The `!` bash-mode prompt in Claude Code changed its relationship to the sandbox in version 2.1.260. Commands typed there run outside the sandbox even when strict sandbox mode is on, like typing into one's own terminal. Strict sandbox mode is the configuration with this setting:

```
sandbox.allowUnsandboxedCommands: false
```